**A screenshot-heavy app estimates its spend on Claude Sonnet 5.6**

An app that sends screenshots to Claude Sonnet 4.5 should expect both its images and its text to use more tokens on Claude Sonnet 5.6, and any code that rescales image coordinates needs an update. If the company has a Priority Tier commitment, capacity is planned without it. The same holds when leaving Claude Sonnet 4.6, Claude Sonnet 4, or Claude Haiku 4.5. To see the effect on cost, the team does what every migration does: it compares token usage on a few whole requests.